**Only our inference service knows the audience app ID, so surely nothing else in the Azure tenant can get Claude API access through our rule?**

Other identities can. Any identity in your Microsoft Entra tenant is able to request a token for the registered Claude API audience, so a Workload Identity Federation rule limited to `audience` and `tid` (the tenant ID) says nothing about which workload is calling.

A rule authorizes every managed identity and service principal in the tenant if it has no match on `oid` (or on the client ID claim, `azp` or `appid`), or if its `subject_prefix` is a wildcard or a partial GUID. Add an exact match on your service's managed identity object ID through `claims.oid`.